Entry routing for chat, video and the Virtual Agent in Zoom Contact Center is configured with IDs taken from one location: Contact Center Admin -> Flows -> Entry Points. The contact-center skill of the Zoom plugin, in Anthropic's knowledge-work-plugins repository, gives each case its own `.env` key. Web/chat entry flows need `ZCC_CHAT_ENTRY_ID`. Video engagement flows need `ZCC_VIDEO_ENTRY_ID`. Virtual Agent entry routing uses `ZCC_ZVA_ENTRY_ID`, which the skill marks as optional.